A product manager has two jobs for Claude Cowork today. One is collecting feature lists from competitors' sites while she writes a spec. The other is tidying a project board that is open in her Chrome tab right now.

Cowork can use the web in two ways, and each job suits a different one. The built-in browser, part of the Claude Desktop app, fits the research. Claude works in its own browser in the side panel, there is nothing to install, and it doesn't touch her tabs or logins, so she can hand off the web part and keep working.

Claude in Chrome fits the project board. It is an extension through which Claude works in her own Chrome browser, on the page she is already on, with the accounts she is already signed in to.